**Briefing: named tools and stated features of the Lens Studio plugin for Claude**

The Claude marketplace carries a plugin called Lens Studio. In the words of its listing, it is "an agentic AI system" for building, debugging, and generating Lenses for Snapchat and Spectacles, and it brings augmented reality (AR) development assistance into a user's workflow through natural language.

The listing describes the plugin in two ways, with a short list of tools and a longer list of key features.

**The tools.** Three are named:

- Set Lens Studio Property
- Install Lens Studio Package
- Generate Texture

**The features.** These cover more ground than the three tool names do. Where a tool name mentions packages, the feature list says the extension searches and installs packages, music, and assets from libraries. Where a tool name mentions textures, the feature list says it generates 3D models, textures, and face masks with GenAI, or generative AI. The listing also claims conversational manipulation of scene objects, components, and assets.

Some stated features have no obvious counterpart among the three tool names. These include building a complete Lens from a text description, debugging and analyzing a Lens with AI-powered insights, and querying Lens Studio's knowledge base for help and best practices.